**Q: Tier 1, 2 or 3 connector in Claude for Manufacturing: what goes wrong?**

The custom-connector skill in Anthropic's Claude for Manufacturing plugin keeps a table of failure modes by numbered connector tier. Tiers 1, 2 and 3 share two entries. One is token expiry, and Claude is told to name the renewal path. The other is vendor API version changes, which arrive with no warning and mean the surface needs re-testing when they do. Tier 3 has one more failure mode of its own in the table: rate limits, which get hit under real load rather than in testing.